**Joining or starting a Zoom meeting from my Unreal app behaves oddly. My guess is that the wrapper docs are all I need to reread. Correct?**

Not quite. For join/start behavior that doesn't match expectations in the Zoom Meeting SDK for Unreal, the Zoom plugin's "Unreal Common Issues" guide in Anthropic's knowledge-work-plugins repository says to compare the wrapper docs with the base SDK semantics, meaning how the underlying SDK defines the behavior. The wrapper docs are therefore one side of a comparison. The guide adds a second check that concerns credentials: verify token/signature validity and role alignment. Confirm that the token or signature is valid and that the role lines up with the join or start you are attempting.